What an application needs to trace can decide between the two Google Cloud offerings for Claude. For Messages API requests alone, either offering has OpenTelemetry tracing, based on a vendor-neutral standard, on all Claude models. Once Managed Agents sessions must be traced too, the match is Claude Models on Google Cloud (Anthropic managed), because Claude Models on Google Cloud (Google managed) has no Managed Agents listing.